The final upgrade package is the output of step 8, the last step of the SDK Upgrade Workflow in the partner-built Zoom plugin for Claude. It delivers five items for a Zoom SDK upgrade: a step-by-step upgrade matrix, a per-hop code/config change list (a hop being one planned version jump), a deprecated-to-replacement map, risks and rollback notes, and a final target-state checklist.